**What happens if a command Claude runs spews output nonstop?**

*Say a script gets stuck logging in a loop. Is there any hard cap in Claude Code?*

There is one. Claude Code stops a Bash command once its output passes 5 GB. That cap ends the command itself, which makes it different from the limits on how much output Claude gets to read. Those are far smaller: roughly 30,000 characters inline by default for a valid result, with longer output saved to a file that is truncated past 64 MiB, and roughly 10,000 characters for a failure. A foreground command also runs under a timeout, two minutes by default.